**My UI has a "search the web" toggle. How do I grey it out for Claude models that can't use it?**

Ask the Models API. Read the model's `capabilities.server_tools.web_search.supported` value, which tells you whether that model accepts the web search tool. The check happens before any Messages API request is sent, so your app can run it when the user picks a model and enable or disable the toggle from the result.

When the model accepts web search and the toggle is on, add the `web_search` entry to the request's `tools`. Keep in mind that dynamic filtering, the code-based filtering of results in `web_search_20260209` and later, has its own condition: it is available with Claude 4.6 and later models and Claude Mythos Preview.